**`mcp_toolset` in a `tool_addition` block**

An `mcp_toolset` defined in a `tool_addition` block connects an MCP server through the Claude API's MCP connector late in a conversation. `tool_addition` is a block of a mid-conversation system message that offers tools to Claude. The request needs two beta headers together. The first is `inline-tools-2026-09-15`. The second is one of `mcp-client-2026-09-15` or `mcp-client-2026-11-21`. Platform support for these headers should be checked before relying on them.